**Q: I'm new to the prior auth skill in Anthropic's healthcare repo. There's no connector for procedure codes, so I figured Claude just skips checking them?**

It isn't allowed to skip them. The Prior Authorization Review skill's Intake & Assessment subskill, in the anthropics/healthcare repository, treats validation of CPT/HCPCS procedure codes as required, and its list of common mistakes says so directly: "Don't skip CPT/HCPCS validation - it's required even though no MCP exists." Claude is instead told to use WebFetch in Step 2b and check each code against the CMS Fee Schedule. These checks are sequential, one code after another, unlike the NPI, ICD-10 and CMS Coverage MCP connector calls in Step 2, which run concurrently.